**Which fields belong in a revocation request for a Claude sign-in? I expected to identify the user by some profile or connection ID.**

You identify what to revoke with `token`. In signing in with Claude (beta), a sign-in has no user profile, and its token response has no `connection_id`, so neither ID is available to send.

If your app is a public client, meaning one that sends no client assertion, the request carries exactly two parameters: `client_id` and `token`. A public client that sends `connection_id` or `user_profile_id` gets `unauthorized_client` from the revocation endpoint, and the fix is to send `token`.

To end a whole sign-in connection (one made with `offline_access`), use its newest refresh token or the access token issued with it.